**Fetching a specific memory version from a Bedrock memory store in Go**

Given the ID of a memory version, a program reads that version from a Bedrock memory store at `GET /v1/memory_stores/{memory_store_id}/memory_versions/{memory_version_id}`. The matching call in anthropic-sdk-go, Anthropic's SDK for Go, is the beta method `client.Beta.Bedrock.MemoryStores.MemoryVersions.Get`. The string passed after `ctx` is the version ID, not the memory ID or the store ID, and an `anthropic.BetaBedrockMemoryStoreMemoryVersionGetParams` comes last. The version arrives as an `*anthropic.BetaManagedAgentsBedrockMemoryVersion`, along with an error value.

```go
// params is an anthropic.BetaBedrockMemoryStoreMemoryVersionGetParams
version, err := client.Beta.Bedrock.MemoryStores.MemoryVersions.Get(ctx, memoryVersionID, params)
```